An interactive-fiction app lets writers pick a model from a dropdown, and the list mixes older choices such as `claude-sonnet-4-6` with newer ones such as `claude-fable-5-2`. Its developer wants latency and token figures for every option and fears that some would leave holes in the charts.

OpenTelemetry tracing on Claude Platform supports these models:

- Fable: `claude-fable-5-2`, `claude-fable-5-1`, `claude-fable-5`
- Mythos: `claude-mythos-5-2`, `claude-mythos-5-1`, `claude-mythos-5`, `claude-mythos-preview`
- Opus: `claude-opus-5-6`, `claude-opus-5-5`, `claude-opus-5`, `claude-opus-4-8`, `claude-opus-4-7`, `claude-opus-4-6`, `claude-opus-4-5-20251101`
- Sonnet: `claude-sonnet-5-6`, `claude-sonnet-5-5`, `claude-sonnet-5`, `claude-sonnet-4-6`
- Haiku: `claude-haiku-5-5`, `claude-haiku-4-5-20251001`

Both of the developer's examples are on it. Comparing the rest of the dropdown against these twenty identifiers shows which choices are supported before SDK tracing or API tracing is set up.